**A slow, costlier reply after a pause in Claude Code for VS Code**

A response that arrives more slowly and costs more after a break can mean the prompt cache expired and is being rebuilt. If a five-minute lifetime repeatedly lapses between your messages, you can pick the TTL yourself with the `promptCacheTtl` setting or the `CLAUDE_CODE_PROMPT_CACHE_TTL` environment variable, which take `5m` or `1h` and need v2.1.242 or later. The Claude Code VS Code extension signals likely expiry by showing the prompt cache clock icon with no minutes until the next response. Compacting the conversation produces the same minute-less icon.